Work on Zoom Contact Center for the web can reach into neighboring topics, and the partner-built Zoom plugin in Anthropic's knowledge-work-plugins repository names a destination for each. Identity and OAuth go to the oauth skill. The cobrowse workflow goes to cobrowse-sdk. In-client app APIs and auth flows go to zoom-apps-sdk. For preflight and debugging there is a 5-minute checklist in RUNBOOK.md. These four pointers are all set out in the plugin's contact-center/web skill.